# What the Microsoft 365 connector for Claude Desktop is

In Claude for Government, the Microsoft 365 connector gives Claude Desktop access to an agency's Microsoft 365 content. With it, Claude can read and search Outlook mail, the calendar, and files in OneDrive and SharePoint, and it can read Teams chats. An administrator may also choose write permissions, which let Claude send mail, change calendar events, create or replace files, and post in Teams.

**Where it runs.** The connector is local to each member's machine. A member signs in with their own Microsoft account, and Claude Desktop then calls Microsoft Graph directly from that device. Those calls and the member's sign-in tokens stay between the device and Microsoft, and no Anthropic service carries them. Once Claude reads an email or a file into a conversation, that content is handled like anything else the member sends to Claude.

**What it can see.** Sign-in is individual, and the permissions are delegated: the application acts on a member's behalf and is limited to what that member can already do. Claude therefore reaches only content that the signed-in member can open in Microsoft 365. The agency's permissions, sharing rules, and Conditional Access policies apply unchanged. The permission `Files.Read.All` illustrates the limit, since granting it exposes the files the member can open and not every file in the tenant.

**What it is not.** Claude for Microsoft 365 has a similar name but is a different product. It is the add-in for Excel, Word, and PowerPoint, and it has a setup of its own, separate from the connector's.